# Design note: one receiver URL, several event types

A platform team already has an enabled organization webhook endpoint at `https://example.com/anthropic-webhooks` that receives `external_key.failed`. (Organization webhooks are a Claude API beta that sends events about an organization to URLs it registers.) The team now also wants `external_key.recovered` at the same receiver, and it considered two approaches.

## Rejected: a second endpoint at the same URL

Two enabled organization webhook endpoints can't share a URL, and a request that would cause that returns a `409`. Adding an endpoint for every event type also uses up a limited supply. An organization may hold at most 32 of these endpoints, and a request that would go past 32 returns a `400`.

## Chosen: update the existing endpoint

```http
POST /v1/organizations/webhooks/{webhook_endpoint_id}
anthropic-beta: webhooks-2026-10-07
```

```json
{
  "enabled_events": ["external_key.failed", "external_key.recovered"]
}
```

The body repeats `external_key.failed` because `enabled_events` in an update replaces the entire list.

## Failure handling for the rollout

- **Unaccepted event type:** if the list contains a type that organization webhook endpoints don't accept, the response is a `400`, and its message enumerates the accepted types. The rollout job logs that message so an engineer can correct the list.
- **Simultaneous change:** if another request modified the organization's endpoints at the same moment, the response is a `409`, and the job retries the request.

Because `409` has those two meanings, the job caps its retries. A conflict that persists sends an engineer to list the endpoints and look for another enabled one with the same `url`. After the update succeeds, the team catches up on missed events, as recommended when event types are first added to an endpoint.